`ccr_agent_proxy_provisioning_link_enabled` appears in the Claude Compliance API feed (GET `/v1/compliance/activities`) when an organization owner enables a credential that a teammate submitted through an agent proxy provisioning link. The disabled rule that was created at submission is switched to enforce, so the credential now takes traffic through the Claude Code agent proxy. The owner is the actor on this activity. To identify the teammate who supplied the credential, look at the actor on the earlier `ccr_agent_proxy_provisioning_link_submitted` event.